**Q: After a few hours in one Claude Code session, Claude seems fuzzy about things we settled at the start. What's going on?**

You are likely filling the context window, which is the maximum amount of text the model can consider at once. When the window fills up, Claude can no longer see the oldest parts of the conversation clearly, and quality drops. Claude Code shows a live indicator of how full the context window is, so you can watch it as you work. Two commands keep it under control: `/compact` summarizes the conversation so you can continue a long task, and `/clear` wipes the chat history for a new task and cannot be undone.